**Q: My Claude Tag prep note this morning says an attendee still hasn't answered my question. Safe to bring it up in the meeting?**

Check first. Open the thread or email that the note cites before you raise the item, because the other person may have answered after the note was posted.

With a meeting-prep routine in your direct message (DM), Claude Tag posts the notes each morning for that day's meetings, drawing on the calendar event, your email and Slack threads with the attendees, and your documents. A note posted in the morning can't include a reply that arrived at noon, so an item listed as open may be settled by an afternoon meeting.